# Questions and answers: Claude for M365 paths that provision nothing

**What tool deploys Claude's Office add-ins on a third-party platform?**
The `claude-for-msft-365-install` plugin configures and deploys the Claude for M365 add-in across an organization that uses an LLM gateway, Amazon Bedrock, Google Cloud Vertex AI or Microsoft Foundry. Its guided flow, started inside Claude with `/claude-for-msft-365-install:setup`, generates the add-in manifest, obtains admin consent and provisions cloud resources for Bedrock or Vertex AI direct.

**Does the wizard always create something in my cloud account?**
No. On the LLM gateway path and the Foundry direct path, the wizard provisions no resources.

**What does it do for an LLM gateway?**
On this path, requests route through your gateway, such as LiteLLM, Portkey or Kong, to your chosen provider. The wizard asks for the gateway URL and token, works out the API format, generates the manifest and handles Azure admin consent.

**What does it do for Foundry direct?**
Here the add-in calls your Microsoft Foundry resource directly. The wizard captures two values and then generates the manifest:

- `azure_resource_name`, the name of the resource
- `azure_api_key`, the resource API key

**We want Foundry sign-in without an API key. Is the generated manifest enough?**
It is not. Keyless sign-in authenticates with each user's Microsoft Entra ID token, and it requires further parameters that you add to the manifest after the wizard generates it.

**Do end users notice which path we chose?**
The IT admin selects the path during deployment, and end users see the same interface on all four.